# Worked Example: Missing Events and a Rejoin Link That Opens the Browser

Suppose a developer has integrated the Zoom Contact Center Android SDK and finds two faults in testing. The app receives no SDK events, and tapping a rejoin link opens the browser instead of the app.

The developer turns to the Zoom plugin, a partner-built Claude plugin in the anthropics/knowledge-work-plugins GitHub repository. Its contact-center skill includes an Android troubleshooting guide with five entries, each pairing a cause with a fix. Three of them, on inconsistent behavior across screens, on `NoClassDefFoundError` or viewBinding errors, and on a video or chat UI that does not open, describe other symptoms. The remaining two, on events not firing and on rejoin links, fit this case.

**The missing events.** The guide offers two possible causes: a listener (the object that receives SDK events) that was attached after service launch, or one that was removed early. The developer checks both. In this app the listener is never removed early, but it is added after the call to `fetchUI`. Following the guide's fix, the developer reorders the code so that listeners are added before `fetchUI`.

**The rejoin link.** For a link that reaches the browser but not the app, the guide's cause is a deep-link host or scheme mismatch. The developer places a generated rejoin URL beside the intent filters in the Android manifest and compares both parts. In this app the scheme agrees but the host differs, so the developer edits the intent filter until it aligns with the generated rejoin URL format, as the guide directs.